**I want to chart how long Claude Managed Agents webhooks take to reach us. Subtracting the `webhook-timestamp` header from the current time gives tiny numbers even for retried events. Why?**

That header marks the delivery attempt, not the event. Anthropic refreshes `webhook-timestamp` on every attempt, which is why a retry still passes the five-minute freshness check in the SDK's `client.beta.webhooks.unwrap()`. A third attempt carries as recent a stamp as the first one did.

For the moment the event occurred, read the top-level `created_at` in the payload:

```json
{
  "type": "event",
  "id": "whe_9d5c1f7e...",
  "created_at": "2026-03-18T14:05:22Z"
}
```

The snippet omits the `data` object. Measure your delay from `created_at`, and the time spent waiting on retries will show up in the chart.